**Help desk runbook: Claude's behavior in Slack doesn't match our records**

Use this runbook when a team reports that Claude Tag joins conversations more or less than expected. It relies on the Claude Tag API, a beta available to Claude Enterprise organizations only. Begin by reading the channel and looking at `reply_mode`, the setting that claude.ai calls **How Claude participates**.

**The read shows a mode that we didn't write.** Ask the team whether someone changed it. A mode chosen by a person in Slack or claude.ai overwrites the stored one, and this holds even in Claude Tag read-only mode.

**The read shows `null`.** The channel stores no reply mode, and a read with `include_inherited` set to `true` gives the source as `{"type": "default"}`. That doesn't prove Claude is using `automatic`. Ask two questions:

1. *Did anyone choose a mode in Slack that wasn't stored, perhaps before the channel was set up?* That choice is still in force. It explains, for example, a channel that reads `null` while Claude waits for @-mentions as under `mention_only`.
2. *Did anyone attach the channel to an on-call setup before Claude's first use?* The channel can then start at `always_awake`, which acts like `automatic` except that Claude doesn't stop reading the channel on its own. The person who attached it can select a different mode, so confirm what they picked.

When both answers are no, Claude uses `automatic`: it reads the channel, replies when it can help, and can stop reading a quiet or busy channel on its own.

**The value was `null` yesterday and shows a mode today.** One expected cause is the earlier unstored choice from Slack, which a later read can return in place of `null`.